# Three model fields compared: `model`, `memory_model`, `analysis_model`

The reference shopping and merchant agents in Anthropic's `anthropics/commerce-agents` repository name their models in configuration, with a separate field for each job.

| Field | Defined on | File | Job |
|---|---|---|---|
| `model` | `BaseAgentConfig` | `commerce_common/config.py` | Runs the turn loop |
| `memory_model` | `BaseAgentConfig` | `commerce_common/config.py` | Runs the post-turn extraction |
| `analysis_model` | `MerchantAgentConfig` | `merchant_agent/config.py` | Runs the delegate; `None` means `model` |

The third field sits on the merchant configuration, and this matches where delegates are found. A delegate is a second model call made apart from the main conversation. `MerchantAgent` has a built-in one named `run_analysis` (described in the commerce-merchant-operations skill) and takes more through `extra_delegates`, whereas `ShoppingAgent` registers no delegates. Leaving `analysis_model` as `None` means that the delegate runs on the same model as the turn loop.

How the settings are carried also differs by runtime:

| Path | What carries the model and effort |
|---|---|
| Agent SDK runtimes | `config.model` and `thinking_effort` are copied into the options |
| Hosted manifests | `model.id` and `model.effort` are set in the manifest |

On the question of which values to use, the commerce-architecture skill of the commerce-builder Claude Code plugin gives one instruction: "Choose the values with your own evals."